# Briefing: The Operations Command Center Dashboard

**What it is.** The `morning-plant-pulse` skill in Anthropic's Claude for Manufacturing plugin keeps one dashboard per site, titled "<Site>: Operations Command Center". The first run creates it and later runs update it in place. The header reads "Updated [timestamp] · data as of [timestamp]", and two panels sit below it.

**Today.** This panel follows a fixed order:

1. The `safety:` lines and any safety-flagged diagnosis record.
2. The freshness banner, which is never a footnote.
3. Today's actions, each with issue, impact, next step, owner role, and whether it is a decision, an investigation or an observation.
4. Output against plan.
5. OEE (overall equipment effectiveness), with its three components shown separately.
6. Downtime ranked both ways, by minutes and by frequency.
7. Priced losses.
8. Exceptions, with a traced reschedule move for each significant one.
9. "Blocked — safety status unknown."
10. The numbered data-problems table with its count.
11. "Checked, nothing wrong," which stays outside that count.

**Trend.** The second panel draws entirely on stored day records, one per production day. It covers OEE and its three components, output against plan and downtime minutes for the last 14 and 30 days, along with week-over-week movers. Days without data appear as gaps, never as zeros. A first run back-fills the days that the exports fully cover. Where there is no history, the panel says so and week-over-week is skipped rather than shown empty.

**How to check the numbers.** The structured dataset comes with the page, including a figures block, which the skill says matters most here because nobody is watching the run. Each count is printed from a computation and listed with its filter, and each trend point is listed with the records behind it. The defect to look for is a problem count that differs from the problems listed beneath it.